**Null group names in Get Connector Usage**

*My report is keyed on `rbac_group_name`, which I took to be always filled in. Some rows now have null there. What happened?*

That field can be null, so it isn't a safe key. In rows from the beta endpoint `GET /v1/organizations/analytics/connectors`, `rbac_group_name` is the resolved display name of an RBAC (role-based access control) group. It is returned alongside `rbac_group_id` when name resolution is available, and it is null if the group has been deleted or its name could not be resolved.

Key the report on `rbac_group_id`, the stable `rbac_group_...` identifier returned when you pass `group_by[]=rbac_group_id`, and show the name as a label when one exists. The endpoint serves Claude Enterprise organizations and needs the `read:analytics` scope.